**Confirming that prompt caching survives the gateway**

To find out whether prompt caching still works once third-party (3P) Claude Desktop traffic passes through an LLM gateway, look at the usage data in the gateway's responses or logs. Set aside each session's first request. Among the later ones, most should show a cache read count far above zero. If all requests show zero, inspect how the gateway transforms requests and how its caching is configured. The field that carries this count is `cache_read_input_tokens`.